**Immersive app and camera mode (Zoom App types)**

Immersive app and camera mode are two of the five Zoom App types in the In-Meeting Apps guide of the Zoom plugin, hosted in Anthropic's `knowledge-work-plugins` repository. An immersive app uses the full-screen Layers API, and its key APIs are `runRenderingContext` and `drawParticipant`. Camera mode is a virtual camera overlay. It relies on `runRenderingContext` too, called with the `view` option set to `'camera'`:

```javascript
runRenderingContext({ view: 'camera' })
```